An unfamiliar term can come up while working with Claude or with language models more broadly. To look up key terms and concepts of this kind, a developer can open https://platform.claude.com/docs/en/about-claude/glossary. The learning resource at that address, which is devoted to terminology and concepts, is the Claude Platform Glossary.